**Is changing the client path enough to make a batch "beta"?**

*My plan was a one-word edit: turn `client.Messages.Batches.New` into `client.Beta.Messages.Batches.New` and keep my request-building code as it is. Will that do?*

No, the types have to move too. In the Claude Go SDK, the beta batch service uses a `Beta`-prefixed twin of each message batch type. On the creation side there are three swaps:

- `MessageBatchNewParams` becomes `BetaMessageBatchNewParams`, which also carries the `Betas` field.
- `MessageBatchNewParamsRequest` becomes `BetaMessageBatchNewParamsRequest`.
- `MessageBatchNewParamsRequestParams` becomes `BetaMessageBatchNewParamsRequestParams`, whose `Messages` are `BetaMessageParam` values.

These nest in the order listed: the batch params hold the requests, and each request holds its own params. Any function of yours that builds or returns one of the three needs the new name in its signature.